# Worked example: counting EFS user profiles on Claude Platform

A software vendor runs two offerings on Claude Platform and provides Enterprise Frontier Safeguards (EFS) to its own customers, known as end customers. One offering is classified as promptable, the other as non-promptable. The vendor needs to know how many user profiles to create, where a user profile is the identity whose ID is sent with each request.

**The promptable offering.** Ten eligible end customers use it. The rule is a single user profile per end customer, or two when that end customer serves Claude to customers of its own. Eight of the ten do not serve Claude onward, so they account for 8 profiles. The remaining two do, and at two profiles apiece they add 4. The subtotal is 12.

**The non-promptable offering.** Two hundred different end customers use it. On Claude Platform all of them can be served with EFS, and the only ones who must be eligible are those storing their own safety data and reviewing their own Safety Cases. Three customers fit that description, and each gets a separate user profile. The other 197 can be covered by one user profile marked as non-promptable. The subtotal is 4.

**Total:** 12 + 4 = 16 user profiles.

An engineer suggests cutting the count by routing the promptable offering's requests through the profile that already covers the 197. That isn't allowed. Traffic from a promptable offering must not go under a shared user profile, and this holds even when both kinds of offering are parts of the same product.